Dele runs a bicycle shop and wants three new things in his Squarespace store before the holidays: a set of lights that he ships in a box, a tune-up appointment, and a voucher that people can give as a present. He wonders whether Claude can add items as different as these.

The Squarespace plugin for Claude has three tools for creating products, one for each product type:

- `squarespace_create_physical_product` for physical products
- `squarespace_create_service_product` for service products
- `squarespace_create_gift_card_product` for gift cards

Dele's list lines up with them. The lights are a physical product, the tune-up is a service, and the voucher is a gift card. Adding products is one of the tasks that the plugin offers to people already selling on Squarespace, and he can ask for all three in one Claude conversation.